**Q: We run a multiagent setup through the Anthropic Terraform provider. What can cause a `budget` on `anthropic_beta_deployment` to be rejected?**

Pricing is the condition to check. The `budget` argument is the enforced spend ceiling copied onto each session created from the deployment, with its amount in cents ("500" is $5). To set it, the deployment agent's model must have a public list price, or the request is rejected. Multiagent setups face the check repeatedly. Each time the deployment fires and copies the cap onto a session, the multiagent roster is re-validated in full, and that validation fails closed in the same way. Passing the check at deployment creation therefore does not exempt the roster on later fires.